Omitting the thinking option did not switch thinking off in Anthropic's 134-task coding benchmark on Claude Managed Agents (October 21 to 23, 2026). It stayed enabled, and the decision about when to think was left to the model, because that is the default behavior there. Readers comparing the effort levels tested should also know which one applies when nothing is specified: for Claude Opus 5.5, the default effort level is `medium`.